A supervisory reviewer signs off on research drafts and wants a fixed list of things to confirm on each quarterly update. The earnings command in the equity-research plugin of Anthropic's anthropics/financial-services repository includes a quality checklist to be met before delivery:

```
- [ ] Earnings data is from latest quarter (not stale)
- [ ] Beat/miss quantified with specific numbers
- [ ] All charts embedded (8-12 total)
- [ ] Sources section with clickable hyperlinks
- [ ] Every figure/table has source citation
- [ ] Guidance changes clearly documented
- [ ] Rating and price target stated upfront
- [ ] 8-12 pages, 3,000-5,000 words
```

Beat/miss here means results measured against consensus estimates. The reviewer can run down the same eight items on the finished DOCX report. Her check remains necessary, because the README makes users responsible for verifying outputs.